Amara administers Claude Code for an engineering firm on Claude for Enterprise. She tightened the central policy yesterday and dislikes the idea that someone who can't reach Anthropic today could keep starting sessions under an older stored copy. She would rather have the tool stop.

By default, Claude Code applies unexpired cached server-managed settings (the organization policy delivered from Anthropic's servers), with some exceptions, when the API is unavailable. The `forceRemoteSettingsRefresh` setting changes that:

```json
{
  "forceRemoteSettingsRefresh": true
}
```

With this value, the Claude Code CLI exits at startup if the API can't be reached, and having a cached copy makes no difference. Signing in through a Claude apps gateway, a self-hosted gateway from which clients fetch managed settings, produces the same exit at startup. In both cases the `claude auth` subcommands are exempt and still run.